`.claude/agents/` is the directory that holds Claude Code subagent definitions, each written as a markdown file. A subagent is a scoped helper that runs inside a single session with its own context window and tool limits. Every definition gives a name, a description of when to use the subagent, and the tools it may touch. Anthropic's AI-native SDLC playbook shows this frontmatter in its example:

```
---
name: verifier
description: Runs the app and checks the change works before the session
  reports done
tools: Bash, Read
---
```

The playbook advises turning repeated jobs into subagents and checking the definitions into git so the whole team shares them.